**`screenshot` and `zoom` in the browser use tool**

`screenshot` and `zoom` are the two capture members of `browser_toolset_20260801`, the Claude API's browser use toolset, which your application executes in its own browser. `screenshot` takes only an optional `tab_id`, captures the viewport and returns an `image` block. `zoom` takes `region` plus an optional `tab_id` and returns a cropped, upscaled `image` of that region, for closer inspection of small text or controls. The region is written `[x0, y0, x1, y1]` in viewport pixels, as in this `zoom` input:

```json
{ "region": [100, 200, 500, 400] }
```